`global.anthropic.claude-sonnet-5-6` identifies Claude Sonnet 5.6 when requests go through Amazon Bedrock (bedrock-runtime). Bedrock is the only one of the model's six platforms with that longer form. The Claude API, Claude Platform on AWS, Microsoft Foundry, Claude Models on Google Cloud (Google managed), and Claude Models on Google Cloud (Anthropic managed) all take the unprefixed `claude-sonnet-5-6`.